Hannah, a game developer, adjusted the shell restrictions for Claude in her main project folder and then started a background session in a different folder. The background session behaved as if her changes did not exist.

The folder matters here. In Claude Code, Bash sandboxing limits where Claude's shell commands can write files and which hosts they can reach, and sandbox settings in `.claude/settings.local.json` apply to one project. Background sessions read settings from the folder they run in, so a session running elsewhere uses that folder's settings instead of the ones she edited. To give the background session her project settings, Hannah needs them in the `.claude/settings.local.json` of the folder it runs in. Settings meant for all her projects can go in `~/.claude/settings.json`. Claude Code can also ignore local entries, for example when managed settings set `allowUnsandboxedCommands` to `false`.